A product designer reviewing a recipe widget complains that each recipe tile has a thick gray outline with sharp corners, which clashes with the chat around it. The developer had guessed the values by eyeballing screenshots. The widget is an MCP App, which Claude renders inside a sandboxed iframe in the conversation.

Guessing is unnecessary, because Claude sends border width, border color and corner radius as host style variables. Once they are on `:root`, for instance through the `applyHostStyleVariables` helper in `@modelcontextprotocol/ext-apps`, a card can take all three from the host:

```css
.card {
  border: var(--border-width-regular, 0.5px) solid var(--color-border-primary);
  border-radius: var(--border-radius-md, 8px);
}
```

Here `--border-width-regular` sets the thickness, `--color-border-primary` sets the line color, and `--border-radius-md` rounds the corners. The values `0.5px` and `8px` are fallbacks that take effect when the widget renders outside a host and those variables are missing.